**File metadata versus file content on Claude Platform**

Information about a file and the contents of a file come from two different requests in the Claude Files API (no longer in beta). For the contents, send `GET /v1/files/{file_id}/content`, the DownloadFile operation. For metadata, leave off the suffix and send `GET /v1/files/{file_id}`. The API names that second operation GetFile, while the SDK exposes it as the method `retrieve_metadata`.